# Files that Claude Code cannot edit or overwrite directly

Claude Code changes files through tools: Read loads a file, Write writes one, and Edit changes one. Some files fall outside what these tools handle, and Claude Code reports an error. These errors and their fixes apply in the CLI, the Desktop app and cloud sessions, because all three wrap the same Claude Code CLI.

**Encoding.** Two messages share one remedy: `File has NUL bytes in its first 8 KB` and `File is UTF-16 big-endian (it starts FE FF), which these tools cannot write`. In either case, ask Claude to make the change with a shell command, and state that the command must keep the file's encoding.

**Length.** A third encoding message looks similar but needs a different request. `File starts with the UTF-16LE byte-order mark (FF FE) but has an odd number of bytes` describes a file whose opening bytes mark it as UTF-16LE while its byte count is odd. The thing to repair here is the length, so ask Claude to fix the file's length with a shell command.

**Size.** Very large files produce `The existing file is too large to overwrite (1GB limit)` or `File is too large to edit`. The route around both is to have Claude change the file with a shell command.

**Incomplete reads.** One refusal in this family needs no shell at all. When an error contains `in one call, so a Write could lose`, you have two options: ask Claude to read the whole file in one Read call, or ask it to use Edit.